**I have main instructions, a forms guide, an API reference and one Python helper. How would you arrange those in an Agent Skill?**

Put them in one directory named for the Skill, with the helper in a `scripts/` subfolder. A custom PDF-processing Skill with exactly those four pieces looks like this:

```text
pdf-processing/
  SKILL.md
  FORMS.md
  REFERENCE.md
  scripts/
    fill_form.py
```

`SKILL.md` holds the main instructions, which Claude reads when the Skill is triggered. `FORMS.md` is the form-filling guide, and `REFERENCE.md` is the detailed API reference. `scripts/fill_form.py` is the utility script, which Claude runs with bash without loading its code into context. Claude accesses those three extra files only when they are referenced, so mention them in your instructions.